# Questions From Finance About Claude Desktop on 3P

*Claude Desktop on 3P is the Claude desktop app with inference running through a third-party provider, which bills for the tokens used.*

**How many seats do we buy?**
None. Claude Desktop on 3P has no seats, and claude.ai spend limits do not apply to it.

**Can the app enforce a budget?**
Not a monetary one. Budgets, alerts, and quotas are set at the cloud provider. The app has a token limit, `inferenceMaxTokensPerWindow`, which applies to each user, per window, on each device. It takes effect only when `inferenceTokenWindowHours` is set as well. Cached tokens are not counted against it, which is why it is no ceiling on the provider's invoice.

**Will we see usage by person or by team?**
That depends on how users authenticate to the provider. Per-user sign-in inside the app gives everyone an identity there. A shared key, whether a bearer token, a service account key, or an API key, does not, and it is meant for a proof of concept with a single team. A credential helper and your own authenticating proxy or gateway are the remaining authentication options. The Enterprise Admin Console does not offer static keys or bearer tokens.

**Which tool attributes the cost?**
Cost attribution tools differ from provider to provider, so check what yours supplies.

**Does the Enterprise Admin Console report usage?**
It has usage analytics as an optional feature. The feature is off by default and has to be turned on.